Reading the first content block of a summarization response works only until a summary fails. With Claude's on-demand compaction, a beta enabled by the header `compact-2026-09-04`, a call that ends abnormally, returns no text or invokes a tool still comes back as HTTP 200, and there is no block in it to read. The response instead reports how the summarization call finished, for example `"max_tokens"` or `"tool_use"`. That report is in `stop_reason`, so inspect that field first and touch the `compaction` block, which holds the summary, afterward.